In code review, a teammate flags a helper in a library's reading-list builder. It creates the run, sends the patron's request to the agent, and returns; the caller starts listening for progress some lines later.

The reviewer is right about the order. With Claude Managed Agents, where Anthropic hosts the agent loop and each run is a session, the sequence is:

1. Create the session with `sessions.create()`.
2. Open the session's event stream.
3. Send the kickoff, the event that starts the work.

The stream carries what the client acts on, including tool-use events needing `user.tool_confirmation` and the status events that end the loop, so it is opened before work begins.

The kickoff is either `user.define_outcome` with a rubric (the default for a single deliverable, such as this list) or `user.message`, never both. Scheduled deployments skip the per-session kickoff, because each firing creates the session autonomously.